An HR business partner spends every review season explaining a sprawling spreadsheet to managers who cannot tell which rows apply to which employee. She would like to know whether another company has made such a thing usable.

Jamf did, according to Anthropic's Claude Cowork deployment guide. Jamf's performance review process lives in a spreadsheet with seven competency facets and branching logic by level and role, a structure the guide says makes perfect sense to the HR team and almost nobody else. The usual path to making it usable, the guide notes, is a quarter of engineering time and a custom internal app.

Jamf built a Claude Cowork skill instead. The skill turns the spreadsheet into a guided, interactive experience in three moves: it asks the manager the right questions, applies the right rubric for the role, and produces the review.